Going through old firewall logs, a network analyst finds one denied connection to `api.anthropic.com` each time a certain container restarted. Nobody reported an outage, and he wants to explain the entry.

The container ran Claude apps gateway, whose host process is the Claude Code CLI. Before v2.1.227, that process sent one `HEAD` request at boot to `/api/hello` on `https://api.anthropic.com`, or on `ANTHROPIC_BASE_URL` when the environment set it. The request carried no body and no credentials. The host process ignored the response, so blocking the request at the egress firewall didn't affect the gateway, which explains the missing outage. It skipped the request entirely when the environment set a proxy variable such as `HTTPS_PROXY` or an mTLS client certificate. Containers with either of those settings left no such entry.